**Q: Who got the first version of Adam Ward's Claude Code sales digest?**

The first tests went to a handful of account executives at Anthropic. Ward's team chose people they knew would be willing to spend time giving feedback and improving the report over time. Those reps helped detect errors and suggested ways to expand or personalize coverage. The digest is a weekly briefing, built with Claude Code, that tells each rep about marketing activity relevant to their accounts. Ward turned the experience into one of his best practices in an August 24, 2026 article: pilot with a small, committed group.